**Anatomy of a Request on Google's Agent Platform**

Of the two Google Cloud offerings for Claude, Claude Models on Google Cloud (Google managed) is the one run by Google as part of Agent Platform. A developer who knows the Messages API will recognize almost everything in its requests. The main differences concern where two pieces of information live.

The first piece is the model. Here the endpoint URL identifies it, so a hand-written cURL body contains no `model` field. That URL finishes with `:rawPredict` for an ordinary request and with `:streamRawPredict` for a streaming one.

The second piece is the version. A cURL request carries `anthropic_version` as a body field, and it is not sent as a header. Two values are available: `vertex-2023-10-16` and the API version `2026-10-21`. A minimal body therefore looks like this:

```json
{
  "anthropic_version": "vertex-2023-10-16",
  "max_tokens": 1024,
  "messages": [
    {"role": "user", "content": "Hey Claude!"}
  ]
}
```

The two fields have, in effect, traded places with respect to the body: `model` leaves it and `anthropic_version` enters it.

How much of this a developer must handle depends on which of the two calling methods is in use. With the Anthropic SDK, both adjustments happen automatically. The SDK takes the `model` value supplied in code and puts it into the URL, and it sets `anthropic_version` to whichever API version it uses with the Claude API. With cURL, the developer makes both changes by hand and also obtains a token, which `gcloud auth print-access-token` can produce. Because that command depends on the gcloud CLI's own login, `gcloud auth login` or `gcloud init` has to be run earlier.